An administrator who has to settle how Claude will work across an organization, and who wants those choices written down rather than left scattered in settings, needs both a way to decide and a record of the result. Claude Academy offers a course for this purpose: it guides the learner through the configuration decisions for Claude Enterprise and captures them in a rollout plan. The full title is "Deploying Claude Enterprise with Confidence: The five decisions that shape your rollout."